Priya runs a small web shop that has nothing to do with AI tooling. A friend who operates a Model Context Protocol (MCP) authorization server mentions that it downloads a file from whatever address an unknown client hands it. She asks whether someone could aim many such servers at her site to knock it offline.

The mechanism in question is OAuth Client ID Metadata Documents, where a client's ID is an HTTPS URL pointing to a JSON description. SEP-991, the MCP proposal created 2025-07-07 and now in Final status, considers this distributed denial of service scenario against a non-MCP server and judges it an unattractive attack. The fetch has no amplification: the bandwidth the attacker spends roughly equals the request that reaches the target. Each authorization server can also aggressively cache fetch results. SEP-991 calls the attack unlikely to appeal, which is not the same as impossible.